# Reference Card: What Each Served Value Becomes in a Leaf

Keep this card beside code that turns an Activity Feed event into a leaf, the record that the Access Transparency transparency log (beta) holds for the event.

Versions `0x01` and `0x02` require the same 11 fields: `id`, `type`, `created_at`, `accessed_at`, `organization_id`, `organization_uuid`, `workspace_id`, `accessor_department`, `reason_code`, `actor` and `resource_details`. Version `0x01` has no optional field. The nested keys are `type` and `email_address` for `actor`, and `type`, `id` and `parent` for `resource_details`.

| Kind of field | How the feed serves it | Result in the leaf |
| --- | --- | --- |
| Required | Omitted or `null` | Key present, value `null` |
| Required | `""` | `""`, which is distinct from `null` |
| Optional (`user_profile_id` in `0x02`) | Any string, including `""` | That string |
| Optional | Omitted or `null` | No key at all |
| Optional | Any other JSON value | Reject the event |
| `actor` or `resource_details` | An object | An object with exactly the keys listed above |
| `actor` or `resource_details` | Omitted or `null` | A single `null` |
| Outside the version's set | Any value | Ignored |

Three rows need extra care.

Absence works in opposite ways for the two kinds of field. A missing required field still appears, as `null`. A missing optional field disappears, so an optional key is never paired with `null` in a leaf.

Inside the objects, `actor.email_address` and `resource_details.parent` are always `null`, and a `parent` that the feed leaves out is written as `null`. An absent object is different: it never expands into an object of `null` fields. Expect this case often, since many access events have no `resource_details`.

The last row covers `workspace_uuid` and `transparency_log_leaf_index`, the event's own position in the log. Both are served on the feed and neither is hashed.